Previewing a presentation privately, changing it in Claude and then presenting it with cue is the sequence one plugin in the Claude marketplace offers. In that sequence the editing happens in Claude, while cue is what the user presents with. The plugin built around this preview, revise and present flow is Cue — Beyond Slides, which turns notes into animated presentations, pitch decks and workshop slides.